**Q: I resend the same long prefix to Claude Mythos 5.2 over and over. If I cache it, what do I pay to store it and to reuse it?**

Prompt caching bills writing to the cache and reading from it at separate rates. On Claude Mythos 5.2, available to organizations verified through Anthropic's programs, the rates per million tokens (MTok) are:

| Operation | Price |
| :-- | :-- |
| 5-minute cache write | $10 / MTok |
| 1-hour cache write | $16 / MTok |
| Cache read | $0.20 / MTok |

Ordinary input on this model is $8 / MTok, so either write costs more than sending the tokens uncached, while a read costs far less. Reading a 100,000-token cached prefix comes to $0.02, against $0.80 at the base input price.